Finding an attorney in one's own jurisdiction can begin with a description typed into Claude. The user explains a legal question, or a situation that calls for an attorney's judgment, and is then matched with an attorney from that jurisdiction. This claim comes from the Claude marketplace listing for the Rocket Lawyer plugin, and the attorney in the match is a Rocket Lawyer attorney.